Signature checking and timestamp checking do not need separate code in a Rust receiver for Claude Managed Agents (beta) webhooks. The SDK does both in a single call, and the same call hands back the event in parsed form once the delivery has passed. The `?` in the line below returns the error to the caller when verification does not succeed. The method is `verify`, found under `client.beta().webhooks()`, and it takes the raw body and the headers:

```rust
let parsed_event = client.beta().webhooks().verify(&body, &headers)?;
```